**Q: What does the cookbook guide "Classifier fallback and billing for Claude Fable 5" actually walk through? I want to know before I block out time for it.**

It demonstrates two connected things for Claude Fable 5: detecting that a request was refused, and falling back, which means handing that request to another model. The guide covers two places where the fallback can happen, on the server or in the SDK, so it's useful whichever side you are leaning toward. You can find it at https://platform.claude.com/cookbook/fable-5-fallback-billing-guide, and it is listed among Claude Platform's refusals and fallback examples.